# Reference: Eval Runner Requirements in the Single Agent Loop Kit

The runner is whatever executes the eval in Anthropic's single-agent-loop-kit. The skill's Baseline step sets these requirements for it.

**Entry point.** The runner calls the app's real entry point, which exercises routing, retries and context assembly.

**Recorded for each task.**

- pass or score
- wall-clock latency
- input and output tokens
- number of model calls
- which agents ran (`by_agent`), required by the kit's chain check

**Output location.** The runner takes a variant name, which labels the version of the system being scored, and writes one JSON row per task and rep to:

```
.claude/hillclimb/<flow>/<variant>/results.jsonl
```

`<flow>` is any short name for the eval, and that folder is the "flow dir" that `compare.py` takes.

**Tools that share this layout.** `/claude-api build-eval` writes it. Both `scripts/compare.py` and `/claude-api hillclimb` read it.

**Existing formats.** A team with a results format it likes keeps that format and writes a small adapter that emits these rows. The fields that `compare.py` reads are listed by:

```
python3 <skill folder>/scripts/compare.py --help
```

**First run.** A new runner is run once with no model in the loop before it ever meets a model. Each stand-in for a write, meaning a substitute for an operation that would change real customer data, is called directly, followed by a check that nothing real changed. The probe, a small trial of the cheapest task and the expected heaviest task ahead of the baseline run, should not be the first time a stand-in is exercised.